An agent that audits websites for broken links fetches arbitrary URLs from inside a cloud sandbox, one per client, with each client paying for Claude. While testing, a developer notices that the sandbox can also reach the cloud's internal metadata address and has an identity file mounted by default.

Both need removing. In Linked billing, offered under the Claude Platform OAuth beta, an agent sandbox should have no mounted identity token and no access to a cloud metadata server. The rule keeps the sandbox from obtaining a JWT that matches the app's client authentication or one of its federation rules.

With such a JWT, code in the sandbox could authenticate as the app itself or as one of its service accounts. That is more than the customer's access token grants, since that token can bill only that one client.